**Q: We need to pull one of our company's Plugins out of circulation for a while, but we might bring it back next quarter. I assumed deleting was the only off switch. Is it?**

No, and deleting is the wrong tool here. The Delete Plugin endpoint of the Claude Plugins API (`DELETE /v1/organizations/plugins/{plugin_id}`) is permanent and removes every version. For an organization-owned Plugin in a Claude Enterprise organization, the reversible route is to change its organization-wide installation setting to `not_available`.

Check the group settings as well. A group's setting overrides the organization-wide one for that group's members, so a group-level setting left in place still governs those people. Remove or change any such group settings so that `not_available` takes effect for everyone.